`MessageCountTokensParams` is the argument type for token counting in Anthropic's beta Rust SDK for the Claude API. You can derive it from a Messages request you already built, using `from` with a reference to the `MessageCreateParams`. Pass the result to `count_tokens` on `client.messages()`, where `client` is an `anthropic::Client`.

```rust
let count = client
    .messages()
    .count_tokens(MessageCountTokensParams::from(&params))
    .await?;
```